# Worked example: piloting console-managed Claude Code

Priya is an Owner of a Claude Desktop third-party (3P) organization that sends model requests through a gateway. Her developers' laptops carry a `managed-settings.json` file, and she wants the Enterprise Admin Console to govern Claude Code in the terminal and in VS Code instead.

She begins by reviewing the settings already saved in the console, then prepares the connection to the gateway and moves the file's settings into the console. Next she turns on sign-in from Claude Code for a pilot group of five, removes the file from their laptops, and sends them the sign-in instructions the same day. Had she needed to keep some managed settings, she would have kept them beside the console at that step.

Four of the five see her settings. The fifth laptop still has a `managed-settings.json` holding one proxy variable. Because even a single Claude Code managed setting makes Claude Code ignore the console completely, unless the managed settings name the organization, she removes that file too.

One pilot developer asks where his requests go now. Priya explains that while his terminal uses the connection, model requests and their content go from the terminal to the gateway. She has set an OpenTelemetry collector, so the terminal also sends it telemetry with the content she selected. Claude Code continues to contact Anthropic for the sign-in, for the console settings, and for a few other things, such as its own telemetry.

Once she has checked that the settings apply, Priya turns on sign-in for everyone else, removes the managed settings from their computers, and sends them the instructions.